**Q: I want extended thinking off in Claude Code on the Anthropic API. `CLAUDE_CODE_DISABLE_THINKING=1` does that, correct?**

No, that variable does something different. With `CLAUDE_CODE_DISABLE_THINKING` set to `1`, Claude Code omits the `thinking` parameter from the API requests for the main conversation's turns, subagent turns and the compaction summary. It is a compatibility option for proxies and gateways that reject the parameter. Leaving the parameter out is not an instruction to stop thinking, so on models that think by default, the model may still think.

To explicitly disable extended thinking on the Anthropic API, use `MAX_THINKING_TOKENS=0` instead:

```bash
export MAX_THINKING_TOKENS=0
claude
```

There are cases where thinking can't be turned off.